**Worked example: a business with only HubSpot and Gmail connected**

An owner using Anthropic's Small Business plugin has authorized two connectors (links to outside tools): HubSpot and Gmail. The plugin's connector map, which its `smb-router` skill consults, shows which lead skills can run on their connected path and which use a fallback.

*`lead-triage`: connected.* HubSpot is its one requirement. Gmail counts among its optional connectors, alongside Microsoft 365, Apollo, Calendar and Clay. With no connectors, it would have worked from a pasted or uploaded lead list.

*`outreach-composer`: connected.* Either Gmail or Microsoft 365 meets its requirement. HubSpot is an optional extra here, as are Apollo, Clay and Mailchimp. The zero-connector version only drafts text for pasting anywhere.

*`speed-to-lead`: connected.* It needs both HubSpot and Mail, meaning Gmail or Microsoft 365, and the owner has that pair. Calendar and RingEx Chat could be added. Forwarded or pasted inquiries are its fallback.

*The scheduled inquiry chain: available.* This flow lives inside `speed-to-lead` and has that skill's gate (HubSpot + Gmail). It is the plugin's twelfth flow and has no folder, unlike the eleven commands that do: `/call-list`, `/close-month`, `/grow-pipeline`, `/marketing-monday`, `/monday-brief`, `/pay-the-bills`, `/plan-payroll`, `/reactivate`, `/report-pack`, `/restock` and `/tax-prep`.

*`lead-finder`: fallback.* Its connected path needs Apollo or Clay. HubSpot is only optional for this skill, so having it does not open the gate. The owner can still use the skill through web research plus a customer CSV, or can connect Apollo or Clay.